# Decision guide: which EFS data needs your own bucket?

Enterprise Frontier Safeguards (EFS), currently in beta, supports customer-owned storage: workspace data goes to a bucket in your cloud account instead of storage that Anthropic manages. How much data has to go there depends on the platform that you use. Three categories are involved:

- Sealed Safety Data: prompts, responses, and model reasoning, encrypted in Anthropic's format.
- Transcripts: readable copies of a prompt and response.
- Safety Correspondence: Safety Cases, Safety Notices, and your Safety Case Responses.

**If you use Claude Platform,** you have a choice to make. Your bucket is mandatory for Sealed Safety Data. Sending Transcripts and Safety Cases to it is optional.

**If you use Claude Models on Google Cloud (Anthropic managed),** the choice is made for you. EFS requires customer-owned storage for Sealed Safety Data, and it requires it for Transcripts and Safety Cases as well.

**If you use Claude Platform on AWS,** you bring the storage for all three categories. You hold the data yourself, governed by your access policies and your audit logging. Once the relevant response has been generated and the prompts and responses are written to your bucket, Anthropic promptly deletes them.

| Platform | Sealed Safety Data | Transcripts and Safety Cases |
| --- | --- | --- |
| Claude Platform | Required | Optional |
| Claude Models on Google Cloud (Anthropic managed) | Required | Required |
| Claude Platform on AWS | You provide storage | You provide storage |

Every row needs a customer bucket for Sealed Safety Data. Claude Platform is the only one of the three where the other data is left to your decision.